**Q: Limits and formatting rules for download entry values?**

For the browser use tool (`browser_toolset_20260801`) in the Claude API, these rules cover download entries in the `state_changes` array of a `browser_state` block:

- `download_id`, `url`, `path` and `error` are each limited to 4,096 characters.
- Those four fields can't contain control characters, Unicode line separators or Unicode paragraph separators.
- `download_id` must be non-empty.
- `size_bytes` must be a non-negative integer.

Send the values without adding escapes of your own. When the API turns an entry into text for Claude, it wraps `url`, `path` and `error` in double quotes and escapes any double quotes and backslashes inside them. That quoting doesn't make the values safe: treat all three as untrusted text, since Claude reads them.